**Claude Code has a setting, a flag and a slash command for adding directories. Are they just three names for the same thing?**

For file access they are equivalent. Whether you use the `additionalDirectories` setting, the `--add-dir` flag or the `/add-dir` command, Claude can read and edit files in the added directory. They differ in which of that directory's instructions load:

| Added with | CLAUDE.md and `.claude/rules/` | Skills |
| :- | :- | :- |
| `additionalDirectories` setting | Not loaded | Loaded when set in `.claude/settings.local.json`, in v2.1.349 or later |
| `--add-dir` or `/add-dir` | Loaded only with `CLAUDE_CODE_ADDITIONAL_DIRECTORIES_CLAUDE_MD` set | Loaded |

Choose by what Claude should know about the directory. To have it follow the added directory's CLAUDE.md, use the flag or the command together with the environment variable.